# How to build a redline under the policy-redraft skill

These steps describe how the `/regulatory-legal:policy-redraft` skill in Anthropic's claude-for-legal repository instructs Claude to mark up a policy. A redline is a version of the text that shows deletions and insertions. The gap is the shortfall between the policy and a regulation that the redraft is meant to close.

1. **Pick only the affected sections.** Any section that the gap does not affect is left alone. The skill's reasoning is that edits outside the gap look like the AI opined on things it wasn't asked to opine on, and they make the review harder.

2. **Choose the smallest unit that works.** Strike a word before a sentence, a sentence before a paragraph, and a paragraph before a section. Do not restyle the whole policy.

3. **Apply the markup.** Deleted wording is written as `~~struck text~~`, and inserted wording is set in bold.

4. **Explain each change where it occurs.** Every edit carries an inline comment giving the reason: the rule, the cite and the gap being closed. The skill offers this sample:

```
[Change: added biometric identifiers to the PII definition per COPPA 2025 amendments, 16 CFR 312.2 (effective Apr 22 2026) [verify]]
```

5. **Tag what has not been verified.** If an effective date, threshold, citation or requirement came from model knowledge or an unverified source, put `[verify]` next to it in the redraft itself, and not just in the memo's change summary.

6. **Keep the tags from the diff.** The source tags `[Federal Register]`, `[web search — verify]`, `[model knowledge — verify]` and `[user provided]` move from the diff into the redraft without being stripped.